**Q: First app, first month on Claude Max with its $100 of API credits. What actually determines how quickly that gets eaten?**

Two things drive most of your monthly Claude API cost: the model you choose and how often your application runs. The same is true for the credits that come with Ultra and Team plans.

To make the credits last longer, choose a model that fits each task, deciding separately for each job your app does. Then look for context that your app sends repeatedly, such as the same instructions or reference text on many requests, and use prompt caching for it. Checking pricing and watching the Cost page in the Claude Console (`platform.claude.com/spending/cost`) lets you follow your spend as you make these changes.